`anthropic-beta` is the Claude API header that carries beta feature IDs, and a raw HTTP request needs it whenever it uses a beta feature. Refusal fallbacks are one example. On Claude Fable 5.2 (`claude-fable-5-2`), safety classifiers may decline a request, and the beta `fallbacks` parameter has the API re-run it on another model inside the same call. The cURL request below pairs that parameter with the ID `server-side-fallback-2026-07-01`:

```bash
curl -s https://api.anthropic.com/v1/messages \
  -H "Content-Type: application/json" \
  -H "x-api-key: $ANTHROPIC_API_KEY" \
  -H "anthropic-version: 2026-10-21" \
  -H "anthropic-beta: server-side-fallback-2026-07-01" \
  -d '{
    "model": "claude-fable-5-2",
    "max_tokens": 16000,
    "fallbacks": [{"model": "claude-opus-4-8"}],
    "messages": [{"role": "user", "content": "Hello"}]
  }'
```